Dmitri, a freelance web developer, was clearing out extensions he no longer needed in Claude Code. A confirmation question appeared, he tapped `y` from muscle memory, and the question stayed unanswered. He tried `n` to back out and got the same result.

His keyboard is fine. Claude Code 2.1.326 (November 16, 2026) changed the uninstall, remove and switch questions in `/plugin` into lists. From that version, the `y`, `n` and `u` keys no longer answered them. To respond, Dmitri moves through the list with the arrow keys until his choice is selected and then presses Enter. If he changes his mind and wants to leave the plugin as it is, Esc cancels the question. Any cheat sheet he keeps that says "press `y` to confirm" for these `/plugin` questions describes versions before 2.1.326 and should be updated.